# How to request extended output in a Message Batch with the Python SDK

The Message Batches API processes many Messages requests asynchronously. Extended output is a beta option for batches that lets one request produce a much longer answer than usual. It suits long single-turn responses: book-length drafts, technical documentation, exhaustive data extraction, large code scaffolds and long reasoning chains.

**1. Pick a model.** It needs a batches ceiling in the output limits table. Claude Opus 5.5 qualifies.

**2. Use the batch endpoint.** Extended output works only on the Message Batches API.

**3. Send the beta header.** `output-300k-2026-03-24` lifts the `max_tokens` cap from 128,000 to 300,000. In Python, pass it in `betas` on `client.beta.messages.batches.create`, and take both request types from the beta modules.

```python
import anthropic
from anthropic.types.beta.message_create_params import MessageCreateParamsNonStreaming
from anthropic.types.beta.messages.batch_create_params import Request

client = anthropic.Anthropic()

message_batch = client.beta.messages.batches.create(
    betas=["output-300k-2026-03-24"],
    requests=[
        Request(
            custom_id="long-form-request",
            params=MessageCreateParamsNonStreaming(
                model="claude-opus-5-5",
                max_tokens=300_000,
                messages=[
                    {
                        "role": "user",
                        "content": "Write a comprehensive technical guide to building distributed systems.",
                    }
                ],
            ),
        ),
    ],
)

print(message_batch)
```

Other SDKs spell the limit differently. Java and PHP use `maxTokens`, while C# and Go use `MaxTokens`.

**4. Allow time.** One response of 300,000 tokens can take over an hour to generate. Batches have a 24-hour processing window, so plan how much long-form work goes into each batch with that window in mind.

**5. Budget at normal batch rates.** Extended output is billed at standard batch pricing.